"Why is half the traffic missing?" asks the developer of a sheet-music practice app. Logging is turned all the way up, ordinary calls to Claude show their contents, yet uploaded scores and the live practice feedback leave no body in the output.

Nothing is broken. With `logLevel: "debug"`, the Anthropic TypeScript SDK logs HTTP requests and responses with headers and most bodies, and it omits three kinds of bodies:

- the bodies of file uploads and file downloads
- streamed responses
- error responses that the SDK retries

Streams have one exception: an event that the SDK can't parse is logged. The uploaded scores fall under the first item and the streamed feedback under the second. The third explains why a 429 or 5xx response followed by an automatic retry leaves no error body behind.